When no recommended value exists for a control, Security posture in claude.ai has nothing to rate that control against. The page, which compares an organization's Claude settings with Anthropic's recommended security controls, still reports such a control but leaves it unrated. The control identified as `allowed_invite_domains` behaves this way. Security posture's name for this kind is information-only control, as distinct from automatic and manual controls.